Results that can be traced, reproduced, and defended, produced by software that runs next to the scientist's own data: these are the properties Anthropic says it built into one of its life science products. That product is Claude Science, an application for the digital steps of life science that was in beta when Anthropic described it in the Claude Science product guide.